A data engineer at a coaching platform notices finished sessions flipping back to "running" because an earlier notification arrived late, and some notifications being counted twice.

The `projectEvent` example in the Zoom plugin from anthropics/knowledge-work-plugins guards against both. Its dedupe key joins the event name, `event_ts` and the meeting object's `uuid` or `id`, and an event whose key was already seen is dropped. Dedupe entries are stored for 86400 seconds.

```ts
const dedupeKey = `${evt.event}:${evt.event_ts}:${evt.payload?.object?.uuid || evt.payload?.object?.id || 'unknown'}`;
const seen = await dedupe.get(dedupeKey);
if (seen) return;
```

The stale event guard compares the event's time with `lastEventTs` in the meeting's stored state, `current`. An older event is marked stale and skipped:

```ts
if (evt.event_ts < current.lastEventTs) {
  await dedupe.put(dedupeKey, { stale: true }, 86400);
  return;
}
```

Events that pass both checks update the state and are recorded as `{ ok: true }`.